**Looking around before touching anything**

A new hire named Aisha has been asked to estimate a refactor of the checkout flow. Her habit is to open each Claude Code request with "don't change anything yet, just look," and she wonders whether the tool has a setting for that stage of work.

It does: plan mode, one of Claude Code's permission modes, which set what Claude can do without asking first. Plan mode is intended for exploring a codebase before changing it. She starts it with a flag:

```bash
claude --permission-mode plan
```

Without a prompt, plan mode runs reads, plus commands that the auto mode classifier, a model that reviews actions, approves. The setup needs no isolation, so Aisha can run it directly in her checkout with no container or sandbox.